**Custom Okta claims in Workload Identity Federation**

Custom claims are extra values added to an Okta access token in the **Claims** tab of the authorization server. For Workload Identity Federation (WIF) to the Claude API, they allow finer-grained scoping of which tokens are accepted. Defining a claim in Okta is the first half of the work. The second half happens in the Anthropic federation rule, which checks the claim in one of two ways: through its `claims` map, or through a `condition` written in Common Expression Language (CEL).